**Claude Code and Claude Cowork compared**

Anthropic offers two products that share one agentic approach, meaning that Claude works through a task in steps instead of only answering. They differ in the kind of work that each is built for.

| | Claude Code | Claude Cowork |
|---|---|---|
| Built for | Software engineering | Non-coding knowledge work |
| Typical activity | Writing, debugging and shipping code | Research, analysis, document creation and other multi-step tasks |
| Computer use | Research preview | Research preview |

Claude Code comes in four forms: a terminal tool, a desktop app, a web interface and a mobile app. It integrates with GitHub and with popular IDEs such as VS Code and JetBrains.

Although Cowork is aimed at non-coding work, code files are among the file types it can understand. Anthropic says this covers pretty much any programming language and lists Python (.py), JavaScript (.js), TypeScript (.ts), React (.jsx, .tsx), Java, C/C++, Go, Rust, Ruby, PHP, SQL and shell scripts.

Computer use is the capability that lets Claude interact directly with a person's screen in order to open apps, navigate the browser or run tools. Its status is the same in both products: it is a research preview for Cowork and for Claude Code alike. When Claude does work on the screen, it is designed to request permission before it accesses each application. The person can watch what it is doing and halt it at any step.